A decision diff takes the place of a code fix when a history edit has no append-only form under preserved thinking on the Claude API, on models such as Claude Fable 5.2. It has four parts. Measure what the edit costs. Set `prefix_mismatch_behavior` explicitly under the header, to `"error"` (fail loudly) or `"drop_block"` (degrade and keep serving). Log `input_transformations` or the 400 responses, whichever value was picked. Finally, record the cause in the report as *measured and decided*, along with the setting and its cost.